# Handover memo: tracing our Go worker in a Managed Agents self-hosted sandbox

You are taking over the environment worker that we run with the Anthropic Go SDK. Here is how its OpenTelemetry traces get built.

In a self-hosted sandbox for Managed Agents, the tools execute in our sandbox. The Claude API therefore isn't the source of tool spans; the SDK is. Two things keep them flowing, and both are ours to maintain. SDK tracing has to be set up in the process that runs the worker, including a tracer provider (the object that creates spans and passes them to the exporter) registered before the first call. The sandbox also needs network access to our OpenTelemetry Collector, or to the observability platform directly.

Each work item produces one `anthropic.environment.work` span. Under it you will find a span per tool that the worker ran and a span per request that it sent. When a request delivers a tool result, its API span appears under its SDK span. The Python and TypeScript workers behave the same way.

Nesting has a Go-specific rule. A span created inside a tool lands under the tool span when you start it from the `ctx` that the tool runner hands to the tool. Likewise, SDK spans nest under our spans when we call the SDK from inside one of them. If either still fails, recheck the tracer provider setup.

Expect a gap around MCP tools. The SDK's tool span is current while it calls one, but a server can join the trace only when the client library sends trace context in `_meta` and the server reads it. The Go MCP SDK doesn't send it on its own, nor do the TypeScript, Java, Ruby, and PHP ones. Python's `mcp` from version 2.0 and C#'s `ModelContextProtocol` do.